# How to keep Code Mode off in Claude Desktop on 3P

In Code Mode, an experimental feature of Claude Code, Claude writes scripts that call its tools. It starts off, and a user turns it on in their personal Claude Code `settings.json` file. These steps are for administrators of Claude Desktop on third-party (3P) who want it to stay off.

**1. Check whether users can enable it.** They can where Claude Desktop connects directly to Amazon Bedrock, Amazon Bedrock Mantle, Google Cloud's Agent Platform, or Microsoft Foundry and isn't managed from the Enterprise Admin Console. In that setup, Code sessions on the device and on Linux and macOS SSH hosts can run in Code Mode.

**2. Disable the tool.** Add `REPL` to `disabledBuiltinTools` in the Claude Desktop configuration.

**3. Check your existing limits.** On a device configured from a bootstrap server or from a managed source such as an MDM profile, any one of these conditions also keeps Code Mode off:

* `allowedEgressHosts` doesn't contain `*`, unless you allowed Code Mode where you require the sandbox.
* `allowedWorkspaceFolders` is set.
* `disabledBuiltinTools` removes a tool from Code sessions.
* `builtinToolPolicy` sets a tool or a rule to `"ask"`.

**4. Account for running remote sessions.** None of these settings, including the `REPL` entry, guarantees that an existing session on an SSH host leaves Code Mode. Such a session can stay in it until the user archives or deletes the session.